**Q: I'm new to Claude Code and my session is acting strangely. Can it help diagnose itself?**

Run `/debug`. Claude Code 2.1.30 added that command so Claude can help troubleshoot the current session.

Several neighboring changes shipped in the same version. Results from the Task tool began including three metrics: token count, tool uses and duration. A reduced motion mode was added to the config. The `/model` command also changed its timing, and from 2.1.30 it executes immediately instead of being queued. If you are on a version older than 2.1.30, the `/debug` command, the Task tool metrics and the reduced motion mode had not yet been added.